During code review of a wine-pairing chat service, someone spots that the function opening a conversation sets a beta header, while the function sending follow-up turns builds its headers separately and sets none. The author's reasoning was that the feature had already been switched on by the first call.

That reasoning doesn't hold for message threads, the beta Messages API feature that keeps a conversation on the server briefly so later requests send only new messages. The beta header `message-threads-2026-08-12` is required on every request of a thread: the create request that starts it and each continue request after it.

```
anthropic-beta: message-threads-2026-08-12
```

The simplest fix for the wine service is one shared header builder, used for each `POST /v1/messages` call that contains a `thread` field, including a replay, which is a new create request that resends the full conversation.